Picture a C# helper class whose only job is to work with files on Claude Platform. Its calls go through `client.Files` in the official Anthropic C# SDK, and it needs the matching Files API types in scope. Those types have a namespace of their own directly under `Anthropic.Models`, apart from the Messages namespaces. The directive to add at the top of the class names `Anthropic.Models.Files`.

```csharp
// top of a file that calls client.Files
using Anthropic.Models.Files;
```